A custom summarization prompt is an option of compaction on demand, the beta Claude API feature in which Claude summarizes older turns when the application requests it. The prompt you write replaces the default prompt; it is not added to it. Reach for this option when the default summary drops something that a later turn needs.